A developer building apps and agents on the Salesforce Platform may need to author metadata, write Apex, deploy and retrieve behind safety gates, review security, handle reporting, and find out what an org has installed versus what is available. One Claude marketplace plugin lists all of these as its scope. That plugin is Salesforce Development, presented in its listing as the foundation plugin for this kind of work.